A freelance web developer asked Claude Code to tidy up a client's checkout form, and Claude changed several files in one turn. Before she sends the work on, she wants to look at each change separately, in order.

Replay Theater does this. It is a Claude Code mod, meaning a plugin with a hooks module that can change what Claude Code does and draw its own UI. It lets her step through the file edits Claude made in the last turn, one diff at a time. The mod lives in the anthropics/claude-code-playground GitHub repository, in the folder `claude-code/mods/replay-theater`.

It is shared as an example of a mod that records tool calls without changing them and offers a pane with buttons for reviewing them afterwards. It comes as-is, is not an official Anthropic product, and implies no support or maintenance.